The Claude API supports preserved thinking on nine models. They are Claude Fable 5.2, Claude Fable 5.1, Claude Mythos 5.2, Claude Mythos 5.1, Claude Opus 5.6, Claude Opus 5.5, Claude Sonnet 5.6, Claude Sonnet 5.5, and Claude Haiku 5.5. On each of them, preserved thinking determines whether a thinking block sent back from an earlier turn can be used by the model. The list is identical for the Messages API and for Managed Agents.